Outputs as long as 300k tokens are available in beta through the Message Batches API, on a specific set of models. In the Opus line these are Claude Opus 4.6, 4.7, 4.8, 5 and 5.5; in the Sonnet line, Claude Sonnet 4.6, 5 and 5.5; and in the Haiku line, Claude Haiku 5.5 but not Claude Haiku 4.5. The higher limit is enabled by sending the beta header `output-300k-2026-03-24`.